Nobody edits old turns in a legal-intake chatbot on Claude Mythos 5.2, yet conversations resumed after a restart keep losing their reasoning. The backend parses each exchange into its own dataclasses, saves those, and reconstructs the request from them.

That round trip is the likely cause. Mythos 5.2 has preserved thinking: the Claude API checks every `thinking` block against the messages that preceded it. Passing history through ORM objects, dataclasses or a "normalize" pass is where interior whitespace, number formatting, key coercion and string-versus-block shapes drift, and the check tolerates only a limited set of differences.

The remedy is to store and echo the wire bytes. Save the `messages` array exactly as sent and the assistant content exactly as received, then replay that stored form. History is never rebuilt from the domain model.